Users of a podcast-scripting assistant can fix typos in messages they sent earlier, and the app overwrites the stored copy before the next Messages API call. After the move to Claude Opus 5.6, those follow-up calls fail with a 400 error saying "bound to a different conversation".

The cause is the prefix check. Whenever a request to Claude Opus 5.6 sends back a thinking block (the content block for the model's reasoning), the Claude API verifies that the `system` prompt, the `tools`, and the messages ahead of that block are unchanged. An overwritten message fails the check, and by default a failure returns that error.

Conversations on Claude Opus 5.6 need to be append-only, so the app should leave old turns alone and send the correction as a new message. The fields are `system_` in the Ruby SDK, and `System` and `Tools` in C# and Go.